**Q: What if the subagent never produces JSON that fits my schema? Does the Claude Code workflow retry forever?**

No, the attempts are limited. In a dynamic workflow script, an `agent()` call with a `schema` option expects the subagent to return JSON matching that shape. If the output still fails validation after five attempts, the call fails with an error, and that error includes the last validation failure so you can see what didn't match. To use a count other than five, set `MAX_STRUCTURED_OUTPUT_RETRIES`.

This differs from a schema that Claude Code can prove contradicts itself, such as a `required` key ruled out by `additionalProperties: false`. In that case the call fails up front and the subagent never starts.